To fetch your Compliance API Activity Feed on Claude Platform on AWS, begin by picking the region of any one of your workspaces, since it fills the `{region}` part of the hostname. Add the header `anthropic-version: 2023-06-01`, sign with AWS credentials, and use the `GET` method over HTTPS. The host and path combine into this endpoint:

```text
https://aws-external-anthropic.{region}.api.aws/v1/compliance/activities
```